Whether a repeated maintenance note counts as evidence depends on the machines it spans. A failure recurring on same-model siblings is a fleet pattern and gets cited. Identical close-out wording spread over several makes does not qualify as evidence for the broken asset; it is displayed with the label "same text on N assets — not specific to this machine" and kept out of the citations. Anthropic's Claude for Manufacturing plugin draws this line in its breakdown-diagnosis skill.